Before an individual on Claude's Team or Enterprise plan could link a Google account in April 2025, an admin first had to allow Google Workspace access across the whole domain. The connection itself was found in profile settings and was open to every paid user. These were the terms Anthropic gave on April 15, 2025 for the beta of Claude's Google Workspace integration.